**Managing Claude Tag Bundles and reading deleted IDs from Rust**

Creating a Claude Tag Bundle, renaming one, and working with its credentials and domains became possible in the Anthropic SDK for Rust with version 0.5.0 on 2026-12-22. For identifying what a delete call removed, earlier releases added resource-named ID fields: Claude Tag delete responses got them in 0.3.0 (2026-12-18), and further delete responses got them in 0.4.0 (2026-12-21). In those responses, the field that both releases deprecated is `id`.